**Q: Cloud recording and custom local recording sources: covered by the Zoom plugin's Windows recording listener?**

Both have a method. The `MeetingRecordingCtrlEventListener` C++ template, from the Windows Meeting SDK reference of the partner-built Zoom plugin in Anthropic's knowledge-work-plugins repository, implements `onCloudRecordingStatus(RecordingStatus status)` for cloud recording status. It takes the same `RecordingStatus` type as `onRecordingStatus` but simply prints the value. For customized local recording sources there is `onCustomizedLocalRecordingSourceNotification`, which receives an `ICustomizedLocalRecordingLayoutHelper*` named `layout_helper`. The template logs a message there and does not use the pointer.

```cpp
void MeetingRecordingCtrlEventListener::onCloudRecordingStatus(RecordingStatus status) {
    std::cout << "Cloud recording status: " << status << std::endl;
}

void MeetingRecordingCtrlEventListener::onCustomizedLocalRecordingSourceNotification(
    ICustomizedLocalRecordingLayoutHelper* layout_helper) {
    std::cout << "Customized local recording source notification" << std::endl;
}
```